A marketing coordinator needs a simple internal dashboard, but the developers are booked for the quarter, and he doubts that he could make anything useful without them. Zain Lakhani, Chief AI Officer at the product analytics company Pendo, addressed that doubt when describing how Pendo's employees use Claude Code. In Anthropic's customer Q&A with Pendo, he called the pace of progress for the company's strongest adopters "stunning" and said that it makes Pendo's people feel powerful. His reason was that a full dev team isn't needed to build something useful. The remark about pace applies to Pendo's strongest adopters specifically. Lakhani summed up the idea in two short sentences: "Build like an engineer. Think like a team of ten."